The Claude Security plugin for Claude Code reports usage counts through Claude Code's built-in telemetry. The counts cover scans started and finished, findings by severity, patches drafted, which step failed when one does, and how often a scan is suggested after a push. The plugin's Python minor version is reported too. To stop these counts being sent to Anthropic, use Claude Code's own settings and set any one of these:

```
DISABLE_TELEMETRY=1
DO_NOT_TRACK=1
CLAUDE_CODE_DISABLE_NONESSENTIAL_TRAFFIC=1
```